Seven days of upcoming interviews, sorted by day and time, can be pulled from Greenhouse into Claude for a recruiter or a coordinator. The view identifies the candidate, req (job requisition), interview and status, and names the people on every panel. It comes from interview-week, one of the skills listed with the Greenhouse plugin in the Claude marketplace.